Resumable Messages interacts with server-side fallback, the beta Claude Messages API feature that retries refused requests on another model, in two ways. First, when Resumable Messages is turned on, the fallback model starts the interrupted text again. Second, a request that resumes after `max_tokens` or after the server timeout gets no fallback at all, so a refusal on such a request isn't retried on another model.